**Same "not allowed to use this endpoint" text, two status codes. Why?**

Going through logs from code in our `limited` Claude Managed Agents sandboxes, I see this Claude API message as a 403 in some places and a 400 in others.

**Answer:** The status depends on the call. In Claude Managed Agents (beta), two kinds of request from a `limited` cloud sandbox share a message that starts:

```
Requests sent from a sandbox with restricted network access are not allowed to use this endpoint.
```

Creating or updating a vault or vault credential gives it with 403. The 400 version goes with the other restricted calls that fail with 400, apart from redeeming a fallback credit and validating an `mcp_oauth` vault credential, which have their own messages. Either way, move the call out of the sandbox.